Fixing a company's old name in a single short file is enough for every later conversation with Claude to get the name right, in an example Anthropic gave on August 25, 2026. The fix spreads because all that Claude remembers is stored as a list of such files, each open to reading, editing, or deletion by the user. That list appears under Topics in Claude's Memory settings.